# Retrospective: the afternoon our ticket agent looked frozen

**What happened.** Our support-triage agent calls the Claude Messages API from Python and uses several tools per ticket. We moved it to `claude-opus-5-5`, and operators began reporting stalled jobs. The jobs were running. The activity panel had stopped showing the notes that used to appear as text between tool calls.

**Why.** The panel printed text blocks and nothing else. Claude Opus 5.5 writes progress updates, which are short notes between tool calls on its findings and next step. Each one is returned in a thinking block of its own, and that block carries no text by default. We had hit both signs that call for this feature: an interface that goes quiet through a long run of tool calls, and notes that vanish after a model switch.

**Fix.** Three changes were needed. We set `display` to `"updates"` inside `thinking`, sent the beta (the display setting is in beta), and rendered each thinking block that had text.

```python
response = client.beta.messages.create(
    model="claude-opus-5-5",
    max_tokens=16000,
    thinking={"type": "adaptive", "display": "updates"},
    betas=["thinking-display-updates-2026-08-18"],
    tools=tools,
    messages=messages,
)
```

Here `client` is `anthropic.Anthropic()`, and `tools` and `messages` are the agent's existing lists.

**Follow-up.** Our model-change template now asks whether the target model supports progress updates. Nine do: `claude-fable-5-2`, `claude-mythos-5-2`, `claude-fable-5-1`, `claude-mythos-5-1`, `claude-fable-5`, `claude-opus-5-6`, `claude-opus-5-5`, `claude-sonnet-5-6` and `claude-sonnet-5-5`.